**`claude plugin marketplace add` and bare hostnames**

`claude plugin marketplace add` doesn't accept a bare host, meaning an address with no scheme such as `gitlab.example.com/team/plugins`. Claude Code reads it as an `owner/repo` shorthand, finds it invalid, and fails the add. The message tells you to add `https://` or use a local path.

```bash
# Fails as an invalid owner/repo shorthand
claude plugin marketplace add gitlab.example.com/team/plugins
```